Delete RBAC Group Claude Code Managed Settings is an endpoint of the beta Claude API with two effects. It deletes the Claude Code managed settings of one RBAC (role-based access control) Group, and it also removes that group from `rbac_group_order`. The target group is given as `{rbac_group_id}` in the path:

```
DELETE /v1/organizations/claude_code/managed_settings/rbac_groups/{rbac_group_id}
```